**Memo: our two Google Cloud options for Claude thinking**

To: Platform team
Subject: Which Google Cloud offering supports which API

Two Claude offerings on Google Cloud have nearly the same name, and they differ for thinking, the feature that lets Claude reason through a problem before answering.

| Offering | Thinking via Messages API | Thinking via Managed Agents |
| --- | --- | --- |
| Claude Models on Google Cloud (Anthropic managed) | Available, all models | Available, all models |
| Claude Models on Google Cloud (Google managed) | Available, all models | Not listed |

Services that call only the Messages API can use either one. They also have five choices outside Google Cloud, because Messages API thinking covers all models on the Claude API, Claude Platform on AWS, Amazon Bedrock, Amazon Bedrock (bedrock-runtime) and Microsoft Foundry. That makes seven platforms in total.

A project built on Managed Agents has a shorter list. Three platforms show thinking as available there, each for all models: the Anthropic managed Google Cloud offering, the Claude API and Claude Platform on AWS. The Google managed offering belongs with the two Amazon Bedrock entries and Microsoft Foundry, where only the Messages API appears. Please write out "Anthropic managed" or "Google managed" in every ticket, since "Google Cloud" alone doesn't tell a reviewer which row applies.

For the record, the data handling status of thinking is as follows. It is eligible for zero data retention, with restrictions that apply to Covered Models. It is also HIPAA eligible, apart from thinking titles, the short status lines shown while Claude thinks. The applicable endpoint is `/v1/messages` with `thinking`.